**When do our Standard/Premium seats on Claude Enterprise go away, and can we switch earlier than that?**

The change happens at your next contract renewal, when a seat-based Enterprise plan with Standard and Premium seats transitions to the usage-based single Enterprise seat model. Under that model the seat fee includes no usage, and consumption is billed separately at API rates. An earlier move is something you request: contact your Anthropic Contact or the Anthropic Sales team about migrating before renewal. Whichever date you move, review your spend limits in Organization settings > Usage first, because afterward they count all usage and a low limit can quickly block users.